**Q: Can a Claude Code skill cut down on permission prompts for the tools it uses?**

It can, through the `allowed-tools` field in the frontmatter of its `SKILL.md` (the YAML block at the top of the file). The example-command skill in Anthropic's anthropics/claude-plugins-official repository describes this field as the list of pre-approved tools for that skill and notes that it reduces permission prompts. The skill, which belongs to the example-plugin, pre-approves four tools, Read, Glob, Grep and Bash:

```yaml
allowed-tools: [Read, Glob, Grep, Bash]
```

Its instructions then tell Claude to perform the requested action using allowed tools.